# Practice problems: consistency proofs and saved checkpoints

These exercises concern the Access Transparency transparency log, which Anthropic offers in beta through the Compliance API. A checkpoint is a signed commitment to the log's entries and carries a tree size. A consistency proof shows that the current log extends an earlier checkpoint.

**Problem 1.** You saved a checkpoint of tree size 1180. Write the request for a consistency proof.

*Answer.*

```bash
curl --fail-with-body -sS -G \
  "https://api.anthropic.com/v1/compliance/transparency_log/consistency" \
  --data-urlencode "from=1180" \
  -H "x-api-key: $ANTHROPIC_COMPLIANCE_ACCESS_KEY" \
  -H "anthropic-version: 2026-10-21"
```

**Problem 2.** The latest checkpoint has size 1207. Can you ask for a proof from 1180 to 1190 instead?

*Answer.* No. The request sets only the starting size, and the proof always extends to the latest published checkpoint, here 1207.

**Problem 3.** A disk cleanup deleted the checkpoint from Problem 1. Which endpoint returns it?

*Answer.* None does. Historical checkpoints are never served by this API, so keeping the ones you are served is up to you.

**Problem 4.** You now hold the size 1207 checkpoint, the log has published nothing newer, and you send `from=1207`. What comes back?

*Answer.* The empty proof, because `from` equals the latest checkpoint's tree size.

**Problem 5.** Your verifier holds a checkpoint of tree size 0. What value of `from` should it send?

*Answer.* It should make no consistency request. Any log extends the empty log, so there is nothing to prove, and the verifier adopts the latest checkpoint directly. Sending `from=0` would return `400`, since the minimum is 1.